**Why an undated allowlist entry can miss on Agent Platform**

On Google Cloud's Agent Platform, Claude Code may request a model ID that ends in `@` plus a date, in the form of `claude-sonnet-4-5@20250929` (Sonnet 4.5, now retired on that platform). An administrator who allowlists only `claude-sonnet-4-5` will find that it fails to match such an ID. Switching between the `availableModelsMatch` settings is no fix, because the undated string misses under both. The remedy is to write the dated form of the ID into `availableModels`.